**New to this: several teammates need to look at the console on our self-hosted Claude Managed Agents server. How do people log in, and how do I find out what each person can view?**

Sign-in for that console is something you set up. The guide "Use the console on your server" covers both parts of your question, namely setting up sign-in and who sees what: https://platform.claude.com/docs/en/managed-agents/self-hosted/console

The same console is where you click **Run check** to start risk detection right away, which has Claude review agent sessions for risky behavior. If your question extends to who can reach the server itself and what leaves your network, "Data and access in self-hosted Claude Managed Agents" covers that separately: https://platform.claude.com/docs/en/managed-agents/self-hosted-data-and-access